A partner at a small firm worries about what happens when a drafting assistant needs a case and the research database comes back nearly empty. He does not want a plausible citation slipped in from memory.

The brief-section-drafter skill in the litigation-legal plugin of Anthropic's claude-for-legal repository addresses this with a rule called "No silent supplement." It applies when a query to the configured legal research tool (Westlaw, CourtListener, Trellis, Descrybe, or a firm platform) returns few or no results for an authority the draft needs. The skill tells Claude to report what was found and stop. Claude is not to fill the gap from web search or model knowledge without asking first.

The reason concerns who holds the decision: "A partner decides whether to accept lower-confidence sources; the skill does not decide for them."